**Q: Writing CI setup steps for two repos that use Claude in Microsoft Foundry with Entra ID, one pip and one npm. Exact lines?**

Each repo needs two installs: Anthropic's SDK and the Azure Identity library.

Python uses the main `anthropic` package:

```bash
pip install -U "anthropic"
pip install azure-identity
```

TypeScript uses a dedicated Foundry package:

```bash
npm install @anthropic-ai/foundry-sdk
npm install @azure/identity
```

The second line in each block is the Azure Identity library, which you add for Microsoft Entra ID authentication. Watch the asymmetry in the first lines. Python gets Foundry support from the general SDK, whereas TypeScript gets it from `@anthropic-ai/foundry-sdk`. The identity library is also spelled differently: `azure-identity` on pip and `@azure/identity` on npm.